**Q: Claude Code is showing a plugin whose id ends in `@synced`. I never installed it and I haven't added a marketplace with that name. Where did it come from?**

It came from your claude.ai account. When you turn a plugin on for that account, or your organization turns one on for its members, Claude Code loads it too, next to whatever you installed from marketplaces. Its id takes the form `<name>@synced`. No marketplace is involved, and Claude Code keeps no install record for it.

Synced plugins load in three places: Cowork sessions, cloud sessions, and terminal sessions where you sign in with your claude.ai account. The terminal sync needs Claude Code v2.1.273 or later.